A platform engineer is asked by three teammates whether they can let an AI assistant work in the company's identity platform. His questions are practical: whose account would it act under, would he need to hand out one key for everyone, and how far could a request reach?

For the WorkOS connector for Claude, the answers are specific. It authenticates with OAuth 2.0, and Claude acts with the user's own WorkOS identity and permissions, never a shared API key. Each of the three teammates would therefore have Claude working under that teammate's own identity, and the engineer has no common key to pass around. Claude also acts only within a single environment, so a request made through the connector stays inside that one WorkOS environment.